**Q: I'm new to this and want to set up a tracker in Google Sheets with dropdown menus. Is the Automations.app "data validation" skill the one for that?**

Yes, that is the right match. The skill's exact name is google-sheets-data-validation, and it belongs to Google Sheets Skills - Automations.app, a plugin made by Automations.app and listed in the Claude marketplace. The listing states its purpose as "Design Google Sheets trackers with validation rules, dropdowns and conditional formatting." Dropdowns are named directly, and the same skill also covers validation rules for the tracker and conditional formatting for its cells.